**Destinations for data retained by Anthropic's safeguards systems**

Data that Anthropic's safeguards systems retain for a Claude API Workspace can land in Anthropic's storage, or the cloud provider's storage on a provider's platform (`internal`). It can instead go to the organization's External Storage identified by `external_storage_id` (`external`), starting once the attach takes effect. A third type, `none`, applies the organization's zero data retention and is not valid for `transcripts_storage`. The choice is made in `inference_data_privacy.safeguards_storage` of the beta Create Workspace endpoint, with the `efs-2026-10-01` beta header value.

```json
{
  "name": "Team A",
  "inference_data_privacy": {
    "safeguards_storage": {"type": "internal"}
  }
}
```